Nadia, a machine learning researcher, finishes each working session with a pile of scratch files. She wrote a script that removes them, and she keeps a sticky note on her monitor reminding her to run it after she quits Claude. Some days she forgets.

Claude Code handles this with a hook, an action configured to fire on a named event. The event for the end of a session is `SessionEnd`. When cleanup logic never runs at session end, the cause is that no `SessionEnd` hook is configured.

Nadia should add a `SessionEnd` hook for her script in `settings.json`, under the `"hooks"` key. It has to go there, because Claude Code has no standalone hooks file for project or user configuration. Running `/hooks` lists the active hook configurations, so she can confirm that hers loaded.